**Which messages from Anthropic should a customer expect?**

A customer might hear from Anthropic at the start of a link, as spending climbs, and at the end. Spending notices arrive at 80 percent of the cap and at the full cap, though a $0 USD cap triggers neither. Ending notices follow the customer's own unlink, with the responsible person unnamed, or an API termination by the app's back end. Start and end notices link to the Linked platforms page. Certain organizations get nothing. This is the email behavior of Linked billing, a Claude Platform beta.